Benchling chose Claude in Amazon Bedrock in large part for security, according to Anthropic's case study. Life science companies entrust Benchling with their most valuable intellectual property: molecules and their associated data. Because Benchling is built on Amazon Web Services (AWS) infrastructure, Bedrock kept the AI within the secure AWS environment. Co-founder Ashu Singhal said, "The ability to use models that stay within the AWS cloud, that are secured the same way as the rest of our product, dramatically increases our customers' trust in adopting AI."